# Human judgment as input to the Modernization Brief

The code-modernization plugin's modernize-brief command builds its phased plan mostly from analysis files, but some inputs record what people said, and the command gives those inputs special weight.

`PREFLIGHT.md`, when present, holds two things found nowhere else. One is the human's answers to preflight Check 0, covering scope, local build and test, bespoke build infrastructure, prior attempts, and what is off limits. The other is the Check 6 scope boundary, which records whether the code is a slice of a larger codebase and what outside it depends on code inside it. Both constrain the plan more than anything derivable from the code, and a human's answer is never overridden with a guess.

Verdicts on individual business rules arrive in `RULE_REVIEWS.json` or `RULE_REVIEWS.md`, written by `/code-modernization:modernize-review`. They affect the brief's Behavior Contract, the list of P0 rules from `BUSINESS_RULES.md`. A P0 rule is one the system's core purpose depends on, or one that is costly if wrong. These rules must be proven equivalent before any phase ships, and they become the regression suite. A rule marked `confirmed` counts as confirmed by a person. A rule marked `wrong` or `discuss` never enters the contract as settled behavior: it goes to section 7 as an open question carrying the reviewer's note, and it blocks the phase that covers its module.

Confidence creates a second kind of block. Any P0 rule below High confidence is flagged as a blocker that a subject-matter expert (SME) must confirm before its phase starts. An uplift (a same-stack version bump) with no rules file has a different contract: `analysis/$system/BASELINE.md` and the result files it points to, which the new version must reproduce.